# Does `ant auth login` Belong Here? Five Cases Sorted

`ant auth login` is the interactive sign-in of Anthropic's `ant` CLI. It exchanges for a short-lived token and stores an OAuth profile, which leaves no static key to manage. The table sorts five settings by whether it fits.

| Setting | Use it? | What to do |
|---|---|---|
| Your own development machine | Yes | `ant auth login` opens a browser |
| Remote host with no browser | Yes | `ant auth login --no-browser` prints the authorize URL and accepts the code in the terminal |
| CI, servers, containers | No | Workload Identity Federation |
| Claude Platform on AWS | No | AWS variables or flags, such as `AWS_REGION` with `ANTHROPIC_AWS_WORKSPACE_ID` (`ant` 1.42.0 or later) |
| Claude Models on Google Cloud (Anthropic managed) | No | Google Cloud variables or flags |

The three "no" rows have two different reasons. Non-interactive workloads are excluded because interactive login is meant for development on your own machine. On the two cloud platforms the command doesn't apply, and each is configured through settings of its own.

For Google Cloud, those settings are a project and a workspace:

```sh
export ANTHROPIC_GOOGLE_CLOUD_PROJECT="<project>"
export ANTHROPIC_GOOGLE_CLOUD_WORKSPACE_ID="<workspace-id>"
```

Passing `--google-cloud-project` and `--google-cloud-workspace-id` does the same job. On either cloud, other credentials can outrank the platform settings, so setting the variables doesn't prove that they are in effect.

`ant auth status` settles the question by showing which credential source and profile won, along with an `expires` time and the `Config dir`. Read its output yourself. Because it only reports status, a pipeline shouldn't pass or fail a health check on its exit code.